**Q: I sent several settings in one Claude Tag workspace update and one value was refused. My understanding is that nothing was saved, including the valid ones. Is that so?**

Yes. In Anthropic's beta API, Update Slack Workspace stores no setting in the request if any value is refused, so you need to send the valid settings again.

```
POST /v1/organizations/claude_tag/slack_workspaces/{id}
```

The endpoint changes the settings a Slack workspace stores, and it is a partial update. When you rebuild the request, remember the two other rules: a setting left out is unchanged, and a setting sent as null is cleared, which makes the workspace inherit it.